# Decision guide: choosing a request for the Blackbaud connector in Claude

Claude's Blackbaud connector answers questions about Raiser's Edge NXT fundraising data. What you already know and what you want to learn decide which kind of request to make.

**You know only part of a donor's name, or you are looking for relatives.** Ask for a constituent search. Constituents are the donor records in Raiser's Edge NXT, and the connector searches them by full or partial name across the database. An example is "Find all constituents named Williams in our database." Whenever you do have the full name, use it, since it gives a more accurate lookup.

**You want to know what someone gave, when and to which campaign.** Ask for gift records. They show donation amounts, dates, donors and associated campaigns, which makes them the right choice for reviewing engagement, preparing acknowledgments and analyzing giving patterns. State the time period in the request: "What are the details of John Doe's donations over the past year? Include amounts, dates, and campaigns." Gift history analysis works well with timeframes of 1–3 years.

**You are planning an event, comparing how events performed or researching past activities.** Ask for an event search by name or keyword. Claude retrieves details such as dates, locations and funds raised. An example is "Find any events titled 'Annual Gala' and show details including attendance and funds raised."

| What you need | Request type | What to supply |
|---|---|---|
| A donor or family members | Constituent search | A full or partial name |
| Donation amounts, dates and campaigns | Gift records | The donor's name and a time period |
| Event dates, locations and funds raised | Event search | An event name or keyword |